**Previewing an event before it arrives**

An application that streams a Managed Agents session thread on the Claude API (beta) can see an event taking shape before the finished event is delivered. The preview comes as best-effort `event_start` and `event_delta` messages on the same connection. To opt in, the request to the Stream Session Thread Events endpoint includes an array of `BetaManagedAgentsDeltaType` values in the optional query parameter `event_deltas[]`:

```
GET /v1/sessions/{session_id}/threads/{thread_id}/stream?event_deltas[]=agent.message
```